A developer of a weather-data pipeline gets Claude through Claude Models on Google Cloud (Anthropic managed) and wants the agent's code to run on her own machines. A colleague's notes from a Claude API project say to generate a key, install `ant` on the host and run `ant beta:worker poll`.

Those three steps don't apply to her. Self-hosted sandboxes in Claude Managed Agents are in beta on this platform, and there she writes her own worker, the process that claims sessions and executes tool calls, in place of a prebuilt one. It calls the Environments Work endpoints directly and authenticates with Google Cloud credentials. She skips the environment key and the `ant` install on the worker host, starts her worker, and gives it the environment ID. Her own computer still needs the `ant` CLI or an SDK for creating sessions and checking queue stats.